Kwame develops an internal tool on the Claude API that reviews vendor proposals. One version of his prompt gave neatly formatted but shallow reviews. Another gave thorough reasoning in a different layout each time. He has been switching between the two.

He can merge them. Professional prompts for Claude often combine output quality guidelines, which control the format and content of the output, with process steps, which make Claude think through the problem thoroughly before responding.

```
Review this vendor proposal.

Steps:
1. Assess the pricing
2. Assess the delivery timeline
3. Identify risks
4. Reach a recommendation

Guidelines:
1. Keep the review under 400 words
2. Use one heading per topic
3. End with a one-sentence recommendation
```

The combination gives Kwame consistency across reviews, along with confidence that Claude considered all the important factors in reaching its conclusion.